**Model gateway in front of self-hosted Claude Managed Agents. Whose terms cover the model calls?**

Look at where the gateway forwards them, since the terms follow that provider. A gateway that sends calls to the Claude API brings in your data retention agreement and settings with Anthropic. One that sends them to Amazon Bedrock or Claude Models on Google Cloud (Google managed) brings in your agreement with that cloud provider. For Microsoft Foundry, Anthropic's data use terms apply to the calls, with Microsoft's terms also covering your use of Foundry.

The model matters too. Certain models have their own data retention requirement, and it applies wherever those models are offered.